# Troubleshooting: repository problems when a self-hosted Claude Code session starts

Self-hosted environments, in public beta on Team and Enterprise plans, run Claude Code cloud sessions on runners, which are processes you deploy inside your own network. A runner prepares the session's repositories before Claude Code starts, and several different symptoms come from that stage.

**`This runner couldn't read`.** The runner requested a repository using its git credentials, and the git host answered not-found. Either the repository doesn't exist or those credentials can't reach it. An administrator grants the runner's git credentials read access. A user who named a nonexistent repository picks the right one. Both fixes end with starting a new session.

**`This runner couldn’t use a folder on its machine`.** The `[runner:error]` lines in the runner's log are the place to look. When the folder turns out to be a link to your clone, name the clone with `--repository-folder`.

**`could not read context source` in the log.** The git host kept answering HTTP `429`, or a wrapper you installed as `git` kept exiting `75`. A runner without a `checkout` hook (a lifecycle hook that replaces the runner's own clone) can skip a repository that the session only reads from, unless that repository is first among the session's repositories. Start a new session to retry. Before v2.1.311, the session start failed in this case.

**A start or resume that takes minutes.** One cause is a fresh clone. If every runner begins on an empty disk and has no `checkout` hook, it clones the repositories afresh before launching Claude Code, and a session that resumes on an empty disk waits for the same clone again. The `claude_code_self_hosted_runner_session_init_duration_seconds` metric shows how long starts take.